Turning on prompt logging in Claude Code with `OTEL_LOG_USER_PROMPTS=1` also puts the model's replies on `assistant_response` OpenTelemetry log events, because response logging follows the prompt setting unless told otherwise. To log prompts while responses stay redacted, add an explicit `0` for `OTEL_LOG_ASSISTANT_RESPONSES`; a `1` includes responses. Project and local settings have no effect on this variable, so use the shell, user settings, or managed settings.

```bash
export OTEL_LOG_USER_PROMPTS="1"
export OTEL_LOG_ASSISTANT_RESPONSES="0"
claude
```